Reviewing a lockfile diff for a brewery's tasting-note generator, a developer spots an unfamiliar package whose name differs from a well-known HTTP library by a single digit. He wonders whether it is a typo or something that slipped in by mistake.

The package is `httpx2`, and it belongs there. It is a maintained fork of `httpx`, and version 1.x of the `anthropic` Python SDK uses it as its HTTP layer. The 0.x releases used `httpx` itself.

The swap has consequences to check. Modules with `import httpx` or `from httpx` may be handing `httpx` objects to the SDK. Mocking tools such as `respx` or `pytest_httpx`, and tracing integrations such as `HTTPXClientInstrumentor`, patch `httpx` and silently stop seeing SDK traffic.

```bash
rg -n -F "import httpx"
rg -n -F "from httpx"
```